**When the test only checks the handoff**

Hannah manages a support product, and her team reports a high score on a test that measures whether requests reach the right specialist. She wonders whether that number says anything about the answers customers receive.

Anthropic's single-agent-loop-kit has this kind of test in its support-desk example, which is set at the made-up company Tamberwick Home. The file `evals/routing_accuracy.jsonl` is an older eval, and the only thing it checks is which subagent was picked. A subagent is one of the specialists that the router hands work to. Next to it sits `evals/golden.jsonl`, nineteen end-to-end tasks graded on what the agent did and what it told the customer. By reading both files, Hannah can see the difference between an eval limited to the routing choice and one that grades actions and replies.